Fallback credit, currently in beta, is relevant when the retry of a refused Claude Opus 5.6 request is written by the developer instead of being handled by server-side fallback. It applies to each of the three fallback models. Those models are Claude Opus 5.5, Claude Opus 5, and Claude Opus 4.8, the same three that server-side fallback can retry on.